The fields of a Security posture attestation in claude.ai are the structured part of what Anthropic stores when someone attests to a security control. They include:

* The control
* The attestation's value, which is Completed, Accepted risk, or Failed
* When the attestation was made, plus any end date
* The account of the person who attested

In some cases the fields also carry a copy of the current value of an automatic or information-only control. That copy is taken at the moment the person attests.